High-stakes regulatory and compliance documentation goes to Claude by default in one life sciences agent platform, and so do scientific, technical reports. Claude is not the only model there: a suite of foundation models runs behind the scenes, and smart routing selects the best one for each task. Katsuya Noguchi, CTO and Founder of Bluenote, described the routing and the regulatory default in Anthropic's case study on his company's model orchestration approach.